**The presentation pass in math-olympiad**

The presentation pass is the math-olympiad skill's step for producing a clean write-up after verification passes; several drafts are written and a comparator chooses among them. Haiku writes 3 drafts and the comparator picks the cleanest, a step the skill says matters more on Haiku because its raw output is rougher. Sonnet writes 2 and the cleaner one wins. Opus writes 3 under different instructions ("most elegant," "most elementary," "shortest") and the comparator picks the best, since the skill holds that strong models can genuinely produce different styles of proof. The plugin lives in anthropics/claude-plugins-official.